A news-digest product is moving from the Claude API at `api.anthropic.com` to a cloud marketplace. Its architect lists Amazon Bedrock, Microsoft Foundry and Google Cloud as candidates, and asks whether the existing job that collects records of Anthropic staff views will keep receiving data.

That job reads Access Transparency events (`anthropic_access`) from the Compliance API Activity Feed, and coverage depends on the platform. Access Transparency is not available on Microsoft Foundry. Amazon Bedrock and Claude Models on Google Cloud (Google managed) are not covered either. Both are partner-operated platforms, and customers there refer to those platforms' own transparency controls. Similar names matter in this comparison: Claude Platform on AWS and Claude Models on Google Cloud (Anthropic managed) are separate offerings that are covered, and both generate their events within the Compliance API. The architect marks each candidate accordingly.